**MCP tools**

Tools are one of the three core primitives that a Model Context Protocol (MCP) server can expose, alongside resources and prompts. A primitive is a type of thing that MCP clients and servers offer each other. A tool is an executable function that an AI application can invoke to perform an action, for example a file operation, an API call or a database query. Clients execute a tool with the `tools/call` method.